**`anthropic.lib.environments.EnvironmentWorker`: a full Python entrypoint**

`EnvironmentWorker` comes from `anthropic.lib.environments` in the Python SDK and runs a claimed session inside a self-hosted sandbox for Claude Managed Agents (beta). The complete entrypoint wraps `handle_item()` in a task, cancels that task on `SIGINT` or `SIGTERM`, and suppresses the resulting `CancelledError`:

```python
import asyncio
import contextlib
import signal
from anthropic import AsyncAnthropic
from anthropic.lib.environments import EnvironmentWorker


async def main() -> None:
    async with AsyncAnthropic() as client:
        worker = EnvironmentWorker(client, workdir="/workspace")
        task = asyncio.create_task(worker.handle_item())
        loop = asyncio.get_running_loop()
        for signum in (signal.SIGINT, signal.SIGTERM):
            loop.add_signal_handler(signum, task.cancel)
        with contextlib.suppress(asyncio.CancelledError):
            await task


asyncio.run(main())
```

Canceling at container stop lets the worker upload changed memory files and remove the store directories before exit.